Once a bucket is detached, which archiving a linked workspace causes, a response from an Enterprise Frontier Safeguards (EFS) customer might go unread by Anthropic. A platform on Claude Platform that plans to delete a user profile with a linked workspace avoids this by acting early. It halts all requests sent with that user profile ID, and then holds off until the customer has answered their open Safety Cases and those cases have closed.